Marta leads a small consulting team that builds AI tools for clients, and a year into the work she remembers hearing of only one credential her people could earn for Claude. She wonders whether anything has been added for the developers and generalists on her staff.

Anthropic announced three new role-based Claude certifications for members of the Claude Partner Network: Claude Certified Associate: Foundations, Claude Certified Developer: Foundations, and Claude Certified Architect: Professional. The credential Marta remembered, Claude Certified Architect: Foundations, already existed, and the three new ones joined it. The additions cover two further roles, Associate and Developer, and give the Architect role a second certification at the Professional level. They are offered to Claude Partner Network members, so Marta's firm needs that membership for her people to earn them.